A host allowlist, timeouts, size limits and a log of every dereferenced URI are the safeguards that the Model Context Protocol (MCP) 2026-07-28 recommends (SHOULD) when an implementation retrieves remote JSON Schema references. Where no allowlist is used, the minimum is refusing loopback, link-local and private network addresses. These safeguards belong to the opt-in mode for fetching non-local `$ref` values, which an MCP implementation MAY provide. Off by default is the one hard requirement (MUST) on that mode, since automatic dereferencing of network `$ref`s is prohibited.